The `k12-lesson-plan-creation` skill, one of the agent skills included with Claude for Teachers, treats a blank within a sentence as writing space for students and not as a placeholder. On printed Design pages, Claude makes the blank as long as the words that go there. That means about 2 inches for one word, the rest of the line for a phrase, and a longer blank for younger students.